# Decision Guide: Hand a Task to Claude or Keep a Close Watch?

Deciding what to delegate to Claude or another generative AI assistant starts with comparing the task against what this technology currently does well and where it currently falls short.

## Does the task draw on a current strength?

Generative AI's current strengths include:

- versatility across many kinds of tasks
- conversational flow
- connecting to external tools

A task that relies mostly on these is a candidate for handing over.

## Does the task touch a current limit?

Generative AI's current limits include:

- knowledge cutoffs, so information may be outdated
- hallucinations, such as a confidently invented source that sounds plausible but isn't real
- context window size
- complex multi-step reasoning

A task that runs into one of these deserves a closer eye.

## Who contributes what?

The choice is not only between doing everything yourself and leaving everything to the AI. The best applications combine both sides. You bring judgment, creativity, and oversight, and the AI brings speed and scale.

## What does your own evidence say?

Firsthand testing turns these general lists into a decision for your business. After trying Claude on a topic you know well, answer three questions:

1. Which capability showed up most clearly?
2. Which limitation showed up, and would you have caught it if the topic had been unfamiliar to you?
3. Given those results, what is one task you would feel fine handing to AI right now, and what is one you would watch more closely?